Lena is a technical writer whose company has a dozen services, each documented in a different layout. She wants every new reference page to come out in the same shape.

The "Template-Based Generation" pattern for Claude Code plugin commands, shown in the command-development skill of Anthropic's plugin-dev plugin, loads two files together: a template shipped with the plugin and the user's own source file, passed as the first argument `$1`. The `@` prefix references a file. The example `commands/gen-api-docs.md` applies it to API documentation:

```markdown
Template structure: @${CLAUDE_PLUGIN_ROOT}/templates/api-documentation.md

API implementation: @$1

Generate complete API documentation following the template format above.
```

Because the output is asked to follow the template, the format is standardized. The example also requires endpoint descriptions with HTTP methods, request/response schemas, authentication requirements, error codes and handling, curl usage examples and rate limiting information.